**Do session outcomes and Dreams work on a self-hosted Managed Agents server?**

*I'm auditing our client before migrating from hosted Claude Managed Agents. We define outcomes on sessions and we make Dreams calls. Will both carry over?*

Neither will. Session outcomes and Dreams are hosted features that a self-hosted Claude Managed Agents server lacks, and they fail with different status codes.

- **Session outcomes:** Defining an outcome returns a `400` error. Put the description of the task in a `user.message` event and send that to the session instead.
- **Dreams:** Requests return a `404` error. Remove these calls from your client.

So outcome definitions get rewritten as `user.message` events, while the Dreams calls come out of the code.